`artifactsEnabled` is a configuration key in Claude Desktop on third-party (3P) that controls only Design and Slides artifacts, meaning designs and slide decks made with Claude. It doesn't control live artifacts, the interactive pages that Claude saves on the device. Those have their own keys, which apply whatever the value of `artifactsEnabled`, in Code sessions too. In Claude Desktop 20.3155.0 or later, `artifactsEnabled`, `artifactsDesignEnabled` and `artifactsSlidesEnabled` also decide whether users have Design and Slides in Code sessions.